**Worked example: planning a dependency-report agent for Amazon Bedrock**

A team wants a Claude Managed Agents agent (beta) that scans a repository, looks up news about each dependency and writes a weekly report. The agent will run on Amazon Bedrock. Before building it, the team maps each step to a tool in the agent toolset, the set of built-in tools that Managed Agents provides. Bedrock offers that toolset in beta for all models, with an exception for the two web tools.

| Step | Built-in tool | On Amazon Bedrock |
| --- | --- | --- |
| Find manifest files | `glob` | Available |
| Locate version strings | `grep` | Available |
| Search the web for release news | `web_search` | Not available |
| Retrieve a changelog from its URL | `web_fetch` | Not available |
| Save the report | `write` | Available |

Three of the five steps need no change. The search step has a substitute: an agent on Bedrock can use AWS's Web Search Tool through Amazon Bedrock AgentCore Gateway, so the team routes its release-news queries there.

The changelog step remains open, because the built-in `web_fetch` tool is missing on Bedrock as well. The team decides to write a custom tool, which is a user-defined tool that the application runs itself. Claude emits a structured request, the team's code retrieves the changelog, and the code returns the result to the session.

One more item goes into the plan. Sessions in Claude Managed Agents are stateful resources, and a session's transcript persists until the developer deletes it. A weekly job that starts a new session on each run would add a transcript every week, so the team schedules deletion of the old ones it no longer wants.